Before asking for any account review, Aisha downloads records from her CRM and copies documents out of shared storage. She manages accounts for a payroll provider, and she would like the assistant to reach those systems itself, provided she still decides what it can get into.

Connectors in Claude Cowork do that. A connector links Cowork to one of her tools so that it works directly with the system. Aisha sets them up by going to Customize → Connectors in Cowork and connecting the tools she uses, such as Salesforce or Google Drive. She controls the permissions and access. Cowork is more powerful with these direct connections, since an account health summary can then draw on the systems where her team's information lives.